**Q: My executor coerces tool arguments, e.g. the string "5" into an integer. Which version goes back to Claude in the history?**

The original goes back. On Claude API models with preserved thinking, such as Sonnet 5.5, later thinking blocks are checked against the conversation before them, and assistant turns are part of it. Echo `tool_use.input` exactly as the API produced it.

Normalizing for execution is fine when done on a separate copy:

```python
import copy

run_args = copy.deepcopy(original_input)      # tool_use.input as received
run_args["count"] = int(run_args["count"])    # used only to run the tool
```

Here `original_input` stays untouched and is what gets replayed. Text blocks in the assistant turn follow the same rule: send them untrimmed, as received.